**How a host turns on typed captions in a Windows Zoom meeting app**

Only the host sets up manually typed closed captions, as the Zoom plugin's Windows Meeting SDK example (anthropics/knowledge-work-plugins) presents it under the label "Host Only". Two steps are involved: the general captions feature goes on first, and manual caption mode follows. The example's `enableManualCaptions()` function checks each `SDKError` against `SDKERR_SUCCESS`. On the caption interface `IClosedCaptionController`, the steps are `EnableCaptions(true)` and then `EnableMeetingManualCaption(true)`, shown here without the error checks.

```cpp
err = g_captionController->EnableCaptions(true);
err = g_captionController->EnableMeetingManualCaption(true);
```